Every MCP Apps widget in Claude Desktop on third-party (3P) gets a subdomain generated for it and runs there inside a sandboxed iframe. A firewall rule for a single fixed hostname therefore doesn't cover the widgets. As long as `disableNonessentialServices` is `false`, administrators allow `assets.claude.ai`, which supplies the fonts that the widget iframes load, and the wildcard that covers all of the generated subdomains, `*.claudemcpcontent.com`.